# Questions and answers: organization and personal plugin marketplaces in Terraform

These answers concern `anthropic_beta_plugin_marketplaces`, the data source in the Anthropic Terraform provider that lists plugin marketplaces.

**Who can own a plugin marketplace?**
Either the organization or a single member, in which case it is that member's personal plugin marketplace. Each item's `owner` attribute says which.

**What does `owner` contain?**
It contains two nested objects. `organization` stands for a marketplace that the organization owns and has no listed attributes. `user` stands for a member's personal marketplace, and its `user_id` gives the member's User ID.

**Can one kind be requested alone?**
Yes. The optional `owner_type` argument accepts `organization` for the organization's marketplaces and `user` for members' personal ones.

**Which attribute depends on ownership?**
`default_installation_preference` does. In an organization marketplace it is the organization-wide setting applied to every Plugin that lacks a setting of its own, and its named values are `required`, `auto_install`, `available` and `not_available`. For a member's personal marketplace it is null.

**How does an item show where its Plugins come from?**
The `source` attribute reads `manual` when the Plugins are uploaded. It reads `github`, `gitlab` or `public_git` when they are synchronized from the Git repository that the owner connected, and such a marketplace accepts no uploads.

**What happens with a value outside these lists?**
For both `source` and `default_installation_preference`, a value that the API does not yet name is returned exactly as it is stored.